An operator of a Claude API gateway may want one list of the end customers whose Anthropic restriction or ban is still open. Each customer is represented by a user profile, the record that links API requests to that customer. From October 21, 2026, the way to get such a list was to list the organization's profiles and apply the filter introduced that day, written with its trailing brackets as `enforcement_status[]`.